Where should a Python service keep the credential it uses to call Claude? Not in its repository, not in code that ships to clients, and not inside a prompt. Put the Developer API key in a secrets manager and replace it on a regular rotation schedule. At run time, load the value and hand it to the Claude Python SDK client through `api_key`:

```python
client = Anthropic(api_key=key_from_your_secrets_manager)
```